**Whom a minted Claude Code token was meant for**

An identity token minted by the Claude Code agent proxy is addressed differently depending on where its credential points. A token for Google Cloud carries the credential row's workload identity pool provider URL, one for AWS carries a fixed token-exchange value, and one for the direct target carries whatever the row has configured. Anthropic's Compliance API reports that value as `audience` on the `ccr_agent_proxy_anthropic_oidc_token_minted` event, next to `target` (for example "gcp", "aws" or "direct") and the token's expiry time in `token_expires_at`.